**Our finance lead asks whether Anthropic's orchestrator-with-subagents coding costs reflect a full Claude Managed Agents bill. Do they, and what was run?**

They cover tokens only. The costs are list-price token costs with 5-minute prompt caching, each request priced on its own prompt length, and session runtime is excluded. The test itself used 134 repository coding tasks, each graded pass or fail by tests the agent could not see, with five attempts per task in each of three runs, from October 21 to 23, 2026. It ran on Claude Managed Agents multiagent orchestration (the `multiagent_20261001` type). One predefined agent served as the subagent, with inline agents and dynamic workflows turned off. Claude Opus 5.5 orchestrated, and Claude Haiku 5.5 did the subagent work.